**Q: Under zero data retention, where does the prompt text sit while the Claude API exports a trace? And is it the same story for Managed Agents?**

For Messages API requests, the text is held only in memory. An organization with zero data retention can still use Full content, the OpenTelemetry content mode that puts model prompts and responses in spans, and the Claude API keeps the exported content in memory until it delivers it to the destination. After that, your observability platform stores it under its own access and retention settings.

Claude Managed Agents is a different case. It isn't eligible for zero data retention, and its data retention stays the same when you use OpenTelemetry.